**Hedged request**

A hedged request is a second attempt at a task, started once a deadline passes while the first attempt is still unfinished. The application keeps whichever attempt finishes first. It is one of the techniques for bounding the slowest tasks in an application built on the Claude API. Since the work may be carried out two times, hedge only operations that are safe to run twice.